**Obtaining the threat model, SOC 2 report, or penetration testing summary**

Security, compliance, and IT reviewers evaluating Claude for Government for an agency may want the detailed threat model and isolation design, which appear in the security architecture overview. They may also want the SOC 2 Type 2 report or the penetration testing summary. Access to each of these assurance materials comes by request, made through the Anthropic Trust Center (https://trust.anthropic.com).